While tidying a colleague's slide-making script, Hiro deleted a `tools` line that looked unnecessary, since the school he works for defines no tools of its own. The next run failed with `BadRequestError: Skills beta requires the code_execution tool to be included in the request.` The script uses Claude Skills, a beta feature of the Claude API that creates documents in Claude's code execution environment. Per the Claude Cookbook notebook "Introduction to Claude Skills" (October 2025), a request that uses Skills must include the code execution tool, and sending the `skills-2025-10-02` beta without it produces this error. Hiro restores the line in his Anthropic Python SDK call:

```python
response = client.beta.messages.create(
    model="claude-sonnet-4-6",
    max_tokens=4096,
    container={"skills": [{"type": "anthropic", "skill_id": "pptx", "version": "latest"}]},
    tools=[{"type": "code_execution_20250825", "name": "code_execution"}],
    messages=[{"role": "user", "content": "Create a 2-slide presentation about open day"}],
    betas=["code-execution-2025-08-25", "files-api-2025-04-14", "skills-2025-10-02"],
)
```